Nadia runs operations for a web shop and lives in shell pipelines. Today she copies log lines out of her terminal and pastes them into a chat window to ask whether anything looks wrong.

The Claude Code CLI makes that detour unnecessary. It is composable and follows the Unix philosophy, so she can pipe input into it, run it in CI, or chain it with other tools using `claude -p`:

```bash
tail -200 app.log | claude -p "Slack me if you see any anomalies"

claude -p "translate new strings into French and raise a PR for review"

git diff main --name-only | claude -p "review these changed files for security issues"
```

The first command analyzes recent log output, the second automates translations in CI, and the third reviews a batch of changed files.